**Worked Example: Tracing a Conversion Drop with HireOtto Marketing Skills**

Suppose a marketer suspects that conversions on a website have fallen and wants to learn whether performance or measurement is responsible. Three skills in HireOtto Marketing Skills, HireOtto's plugin for Claude, address parts of that question. The sequence below is one way to combine them.

**Step 1: Establish what changed.** The `ga4-performance-review` skill reviews website and marketing performance in GA4 (Google Analytics 4) across comparable periods. It identifies acquisition and conversion changes and investigates meaningful drivers using native batch reporting.

**Step 2: Test the measurement.** The `conversion-tracking-validator` skill validates conversion measurement health, compares activity and investigates regressions across the relevant GA4, Google Ads and GTM (Google Tag Manager) connections that are available. It works with any one of those servers or with a combination, so a marketer who has only GA4 and GTM available can still use it.

**Step 3: Request a tracking change.** If the marketer decides that tracking needs to change, the `gtm-tracking-implementation` skill plans and implements the requested changes. It does so in an explicit unpublished GTM workspace, and it uses native entity tools, the existing configuration, dependency-aware validation and read-back.

Three of the plugin's four connectors match the products in this example. Hireotto Ga4 connects to ga4.hireotto.com, Hireotto Google Ads connects to googleads.hireotto.com, and Hireotto Tag Manager connects to tagmanager.hireotto.com. The fourth, Hireotto Linkedin Ads, connects to linkedinads.hireotto.com, and LinkedIn Ads is not among the connections that the validator's description names.